**`OTEL_*` and `CLAUDE_CODE_OAUTH_TOKEN` in a hook's environment**

The `OTEL_*` exporter variables and `CLAUDE_CODE_OAUTH_TOKEN` are among the environment variables that Claude Code removes from a hook process. A hook is a user-defined handler that Claude Code runs automatically at a lifecycle event, and its process inherits the parent environment apart from the variables that Claude Code takes out. There is one exception for the token: hooks from some official Anthropic plugins can get it as `ANTHROPIC_AUTH_TOKEN`.